**Q: Reviewing an MCP server before connecting it to self-hosted Claude Managed Agents. Anything in its responses I should look for?**

Look for access tokens. An MCP server can write one into an answer, such as a tool result, and the Managed Agents server doesn't always remove it. A token that stays in the answer becomes part of the session history. From there it reaches:

- your inference provider, the service that answers the server's model calls
- workers
- your database and its backups
- anyone who can read the session

Deleting the session through the API removes the history from your database, but the delete doesn't reach copies elsewhere, such as database backups.